Team sharing on Claude Code's Team and Enterprise plans depends on how the session is signed in, following a change in release 2.1.333. A user sees the offer in a session running on their claude.ai login and nowhere else. The command that makes this conditional offer is `/team-onboarding`.